A contractor building a wedding-seating planner emails the client and asks for "the secret string for the Claude account." The client searches the Claude Console, finds no way to make one, and assumes the subscription is broken.

Nothing is broken. Claude Models on Google Cloud (Anthropic managed), the Claude API run by Anthropic and reached through a Google Cloud project, doesn't use API keys. The Claude Console won't create them for the Anthropic organization that setup creates.

The planner proves its identity with Google credentials. Each request needs a Google OAuth 2.0 access token with the `https://www.googleapis.com/auth/cloud-platform` scope, sent in an `Authorization: Bearer` header, with no `x-api-key` header. In Python, the SDK client obtains the token through Google's Application Default Credentials, so the constructor needs no key:

```python
from anthropic import AnthropicGoogleCloud

client = AnthropicGoogleCloud()
```